Seeing "400" in an install log, a developer at a seed and garden catalog assumes a typo in the configuration and rereads the file for an hour. The goal was to let Claude look up planting data on an internal server.

For an MCP tunnel in Claude Enterprise, a 400 from the setup component has four documented causes, each with its own fix:

1. **`maximum of 2 non-archived certificates`:** Make room for the new certificate authority (CA). With an Owner, revoke an unused certificate, because revoking a CA in use makes requests fail immediately on installs that rely on it.
2. **An archived tunnel:** Set up a new tunnel, since archiving is permanent.
3. **A disabled or revoked customer-managed encryption key:** Have the key turned on again.
4. **The organization's configuration:** Contact your Anthropic account team.